**Q: I store Claude Mythos 5.2 conversations and replay them later, sometimes from a different account. I was also going to strip the empty thinking blocks to tidy things up. Any problem with either?**

Both cause trouble. With `claude-mythos-5-2` on the Messages API, `thinking` blocks should go back exactly as you received them on every turn, and that includes the empty ones. Store them with the conversation and leave them unmodified.

The account matters as well. If a Claude Mythos 5.2 thinking block was produced by another account, the API drops it. To keep the earlier reasoning, replay each stored conversation through the account that originally generated it, or through an account linked to that one.